Weekdays at 9am is written "0 9 * * 1-5" when scheduling a Claude Managed Agents deployment with the Anthropic Terraform provider. The string follows POSIX cron format with five fields: minute first, then hour, day-of-month, month and finally day-of-week. Sunday can be written as either 0 or 7, since that last field spans 0-7. The attribute that holds the string is `schedule.cron.expression` on the `anthropic_beta_deployment` resource.

```terraform
expression = "0 9 * * 1-5"
```